Credential deletion for a compromised Claude Enterprise MCP tunnel install exists to stop a later install from using the same certificate authority (CA). Run it against the right target: the cluster context, name, and directory that belong to that install. Backups of the credentials are deleted once no install uses the CA. An evidence copy, if your security team needed one, is the exception and stays.